The free check in Anthropic's single agent loop kit needs no API key and spends nothing. It is run from the support desk example folder:

```bash
cd single-agent-loop-kit/examples/support-desk
KIT_MODEL=fake python3 evals/run_eval.py --variant smoke
```

The output should be nineteen lines ending in `19 tasks ran on the offline stand-in model, 0 harness errors. The plumbing works.` The stand-in model follows keyword rules, so this run is not scored. Scores come from the real run described in the runbook, `examples/support-desk/RUNBOOK.md`.